**Which models kept out of Claude Code's system prompt change**

Haiku, Sonnet, and Opus models up to and including Opus 4.7 were excluded from a change of default that Claude Code made on May 28, 2026, in version 2.1.154. Every other model, Opus 4.8 among them, was covered by it. What those covered models started using by default was the lean system prompt.